**Q: Someone uploads a photo and asks a question at the same moment my async search tool completes. Chronologically the upload came first, so I planned to send it as its own message and the late result next. Good plan for the Claude Messages API?**

That layout gets rejected. Consecutive `user` messages are merged, so the photo and question land ahead of the late result (the `tool_result` following the call's earlier running result), and the API returns `` `tool_result` blocks must come before other content `` as a 400. Arrival order doesn't decide block order here. Send the result first and the user's input behind it:

```text
user message
  1. tool_result  (late result from the search tool)
  2. image        (the photo)
  3. text         (the question)
```